Not every tool call that arrives from the Claude Messages API should be executed. With strict tool use or structured outputs, a response occasionally fails to match the schema, and models later than Claude 5.5 can report this in `stop_reason`. An order-management agent that gets such a response must skip its tool calls and throw away the rest of the content as well. The stop reason that triggers this rule is `schema_enforcement_failed`.